**Briefing: what Anthropic announced for government users of Claude on April 2, 2025**

**The news.** Claude models received authorization for two kinds of government workload through Google Cloud's Vertex AI platform: FedRAMP High, under the Federal Risk and Authorization Management Program, and Department of Defense (DoD) Impact Level 2 (IL2). Anthropic said that federal civilian agencies and defense organizations could therefore use Claude and meet their strict regulatory compliance requirements.

**Models.** Federal agencies gained access to the whole Claude model family, according to Anthropic. The one model it named was Claude 3.7 Sonnet, which it called its most intelligent model as of that date.

**Uses.** Anthropic listed building AI applications and workflows in compliance with stringent security standards, and supporting digital transformation initiatives with frontier AI capabilities.

**Delivery.** Vertex AI serves Claude as APIs, with the models fully managed and serverless. An agency has no infrastructure to provision or manage for them.

**Outlook.** Anthropic described the FedRAMP High and IL2 availability as significant progress for government customers and as groundwork toward future IL5 compatibility. IL5, it said, would enable use of Claude with more sensitive Department of Defense workloads. The announcement presented that compatibility as still to come, and the authorizations it reported that day were FedRAMP High and IL2.